# Code review: three upstreams, four corrections

A pull request adds these entries to a Claude apps gateway's `gateway.yaml`. Each entry under `upstreams` is a destination for model requests.

```yaml
upstreams:
  - provider: anthropicGoogleCloud
    project_id: example-prod
    auth: { api_key: "${CLAUDE_KEY}" }
  - provider: vertex
    region: us-east5
    project_id: example-prod
    auth: { service_account_json: "${file:/secrets/sa.json}" }
  - provider: foundry
    resource: example-foundry
    auth: { api_key: ${FOUNDRY_API_KEY} }
```

**Comment 1, missing field.** The `anthropicGoogleCloud` provider, for Claude Models on Google Cloud (Anthropic managed), requires `workspace_id` as well as `project_id`. Look up the `wrkspc_` ID in the Claude Console. Also confirm that `project_id` is the project where the service was set up.

**Comment 2, wrong kind of credential.** That same upstream authenticates with Google credentials, so an API key doesn't belong in it. Write `auth: {}` for Application Default Credentials, or use `service_account_json` with a key file's path.

**Comment 3, contents instead of a path.** On the `vertex` upstream for Google Cloud's Agent Platform, `${file:…}` would resolve to what is inside the key file. The field wants the path of a JSON key mounted as a secret, a form meant for hosting outside GKE, Cloud Run and GCE.

**Comment 4, quoting.** An API key is a valid choice for Microsoft Foundry when the gateway runs outside AKS, ACI and App Service, but `${…}` must be quoted inside `{ }`.

Revised:

```yaml
upstreams:
  - provider: anthropicGoogleCloud
    project_id: example-prod
    workspace_id: wrkspc_01ABCDEFGHIJKLMN
    auth: {}
  - provider: vertex
    region: us-east5
    project_id: example-prod
    auth: { service_account_json: /secrets/sa.json }
  - provider: foundry
    resource: example-foundry
    auth: { api_key: "${FOUNDRY_API_KEY}" }
```